**Two Retrieval Paths in the Zoom Plugin's zoom-mcp Skill**

The Zoom plugin is a partner-built Claude plugin in Anthropic's knowledge-work-plugins repository on GitHub. It helps with planning, building and debugging Zoom integrations, and it bundles connectors to Zoom's MCP servers, which give Claude tools for working with Zoom data. Its zoom-mcp skill includes an example on transcript and summary retrieval. That example recommends the Zoom MCP server for three goals: searching meeting content, retrieving the assets linked to a meeting, and fetching recording-oriented resources once a meeting is over.

The skill divides this work into two paths, each made of two tool calls.

Path 1 is called semantic search and meeting assets. It begins with `search_meetings` and continues with `get_meeting_assets`. The skill assigns it to requests where the user starts from content, a topic or a time range. Two scopes, the named permissions that the tools check for, are prerequisites: `meeting:read:search` and `meeting:read:assets`. A third prerequisite concerns Zoom's AI Companion features. Features such as Smart Recording and Meeting Summary should be enabled so that the recap data is useful.

Path 2 is called recording-oriented retrieval. It begins with `recordings_list` and continues with `get_recording_resource`. The skill assigns it to users who need transcript-capable resources, resources for playing a recording back, or a lookup of recordings by user or date range. Its prerequisites are two different scopes: `cloud_recording:read:list_user_recordings` and `cloud_recording:read:content`.

The paths therefore differ in their starting point and in their permissions. Path 1 relies on scopes that begin with `meeting:read:`, and Path 2 relies on scopes that begin with `cloud_recording:read:`.